**Q: What counts as a "loop" for a coding agent? And should every task be one?**

The Claude Code team defines loops as agents repeating cycles of work until a stop condition is met. In its June 30, 2026 article "Loop engineering: Getting started with loops," the team sorts loop types by four questions: how the loop is triggered, how it is stopped, which Claude Code primitive it uses (a building block such as `/goal` or `/loop`), and what type of task suits it best.

On your second question, the team's view is that not all tasks require complex loops. Its advice is to start with the simplest solution and use the loop patterns selectively.